**Is there any way to see when someone at Anthropic has looked at our data?**

Yes. The Claude Platform capability for this is called Access Transparency. It gives your organization an audit record of human access to its data by Anthropic personnel. The record is delivered through the Compliance API, where the events show up in the Activity Feed, the stream of activity records for your organization.

Two limits matter from the start. Only eligible customers can get it, so check your contract terms or ask your Anthropic account representative. It also applies to a defined set of content: prompts and responses sent through the Claude Messages API or Claude Code sessions, subject to further coverage limits by feature and platform.